**Does a small edit to an existing file count as a "Contribution" under Anthropic's Claude for Financial Advisors CLA? What about docs?**

Both can count. The Individual Contributor License Agreement (CLA) v2.2 for the Claude for Financial Advisors project defines a "Contribution" as any original work of authorship, and it expressly includes modifications or additions to an existing work. The work must be intentionally submitted to Anthropic for inclusion in, or documentation of, any of the products Anthropic owns or manages, which the agreement calls the "Work." An edit or a piece of documentation falls within the definition when it is original authorship and is submitted intentionally for that purpose.